The code for a bike-rental pricing assistant stalls at one line. Its Go developer has described a small addition function for Claude and now tries to drop that description straight into the request's list of tools, where it does not fit.

In the Claude Go SDK (`github.com/anthropics/anthropic-sdk-go/v2`), the `Tools` field of `anthropic.MessageNewParams` holds `anthropic.ToolUnionParam` values. A custom tool is defined as an `anthropic.ToolParam`, and it must be wrapped in the union before it goes into the slice. The wrapper's `OfTool` field takes a pointer to the tool definition.

```go
addTool := anthropic.ToolParam{
    Name:        "add",
    Description: anthropic.String("Add two integers"),
    InputSchema: anthropic.ToolInputSchemaParam{
        Properties: map[string]any{
            "a": map[string]any{"type": "integer"},
            "b": map[string]any{"type": "integer"},
        },
    },
}
tools := []anthropic.ToolUnionParam{{OfTool: &addTool}}
```

The resulting `tools` slice is passed as `Tools: tools` when calling `client.Messages.New` on the Claude Messages API.